**Why a Claude Code prompt ignores keys over a mod's pane**

Suppose a mod's pane takes up the whole terminal in Claude Code and a question prompt appears on top of it. Most keystrokes do nothing for that prompt until you stop typing for a moment, unless you are in screen reader mode. To remove the delay on Claude Code v2.1.334 or later, give the environment variable `CLAUDE_CODE_DISABLE_EARLY_KEY_GUARD` the value `1`. Project settings and local settings cannot supply it, as Claude Code disregards it there.

```powershell
$env:CLAUDE_CODE_DISABLE_EARLY_KEY_GUARD = "1"
claude
```